A chief operating officer eventually wants automation to help with budgeting and supply decisions, but her leadership team is not yet comfortable handing that work to software. She needs a first step that builds confidence. The 2026 State of AI Agents Report on claude.com argues for starting with research and reporting, which it calls a high-leverage starting point because that work spans every function and level of an organization.

According to the report, organizations that successfully implement agents for research and analysis can do three things: establish governance frameworks, build internal expertise, and demonstrate return on investment (ROI). The report says those results accelerate adoption for higher-stakes uses such as financial planning or supply chain decisions. For her, the sequence the report describes is research agents first, with more sensitive or complex workflows following.